The Claude Agent SDK, according to its cookbook README in anthropics/claude-cookbooks, was originally an internal tool built by Anthropic engineers to accelerate development workflows. The README says that the SDK inadvertently became an effective agent-building framework. Its architecture had been designed to handle the complexity of software development, and it proved well suited to general-purpose agent creation.